**Screen magnifier or screen reader: which Claude Code setting applies**

Screen readers and screen magnifiers are served by separate settings in the Claude Code CLI. For a screen reader, enable screen reader mode (Claude Code 2.1.181 or newer) through `claude --ax-screen-reader`, the environment variable `CLAUDE_AX_SCREEN_READER=1`, or `"axScreenReader": true` in `~/.claude/settings.json`. For a magnifier, the need is a terminal cursor that stays visible. The setting for that, which leaves screen reader mode off, is:

```
CLAUDE_CODE_ACCESSIBILITY=1
```